**Onboarding letter: your first model upgrade is Claude Opus 5.6**

Dear Tomasz,

Welcome aboard. Your first task is moving our Messages API service from Claude Opus 5.5 to Claude Opus 5.6 on the Claude API. Here is what I would want to know in your place.

The visible edit is one string: `claude-opus-5-5` becomes `claude-opus-5-6`. Don't close the ticket there, because a request that succeeds on the current model can come back from Claude Opus 5.6 as a 400 error when the ID is the only thing that changed.

You have a gentle starting point. Prices are identical between Claude Opus 5.5 and Claude Opus 5.6, and our thinking and tool choice settings carry over. Two checks come before anything else. Confirm that we meet the data retention requirement of Claude Opus 5.6, and search our code for places that edit earlier turns of a conversation.

Look at the dependencies next. The SDK constant for Claude Opus 5.6 arrives with the latest SDK version, and if that version is a new major release, we also migrate to API version `2026-10-21`. Our gateway adapts requests according to the model ID, so check that its release recognizes the new one. A release that doesn't might refuse the ID or send settings that Claude Opus 5.6 rejects.

Other teams will ask you for advice, so remember that the changes and the checklist depend on the starting model. Anyone on an Opus model older than Claude Opus 4.1 uses the Claude Opus 4.1 path. Anyone on a Sonnet model older than Claude Sonnet 5 works through the Claude Sonnet migration guide first. Agents on Claude Managed Agents have separate steps for moving to a new model.

Best,
Ines